**Is an older `ant` install enough for live session viewing?**

An `ant` CLI earlier than 1.32.0 does not meet the requirement for attaching a terminal to a Claude Managed Agents session. Following a session's transcript as the agent works, sending it messages, interrupting it, and approving or rejecting pending tool calls interactively are the jobs of `ant beta:sessions connect`, and 1.32.0 is the lowest CLI version that the command accepts. A developer whose CLI predates 1.32.0 needs to update first.